The Claude Security GitHub Action's troubleshooting guide covers two setup problems. If the scan fails within seconds of its start, check that the account serves the models; on Microsoft Foundry, check that they are deployed in `foundry_resource`. If TLS errors come from your own certificate authority, use `sudo` to copy its file to `/usr/local/share/ca-certificates/` as a `.crt` file, and run this command:

```
update-ca-certificates
```